A surveying company on a Claude Enterprise plan has a mixed fleet: Macs in the design office, Windows laptops in accounts, and a few Linux workstations. Field staff often have only a phone. Tomasz, the IT lead, needs to know who can have Claude visit websites for them.

Claude's built-in browser, the browser that comes inside the Claude desktop app, works in Claude Desktop on macOS, Windows, and Linux (beta), so all three kinds of office machine are covered. It is also available on web and mobile, on one condition: the desktop app has to be online. A surveyor who wants to use it from a phone depends on that running desktop app, so Tomasz tells field staff to leave Claude Desktop open and online before heading out. The organization's browser controls are available on Team and Enterprise plans.